# Questions before shipping tool descriptions to Claude (Messages API)

**Is my description complete?**
In the Claude Messages API, the `description` is the plain-text part of a tool definition that Claude reads. Check it for four things: what the tool does, when to use it and when not to, what each parameter means, and what the tool doesn't return.

**Why spend words on when not to use a tool?**
Stating both when a tool applies and when it doesn't helps Claude avoid calling the wrong one. At Meridian, a fictional engineering consultancy, the project lookup tool is limited to questions about one specific project.

**May one tool's description mention another tool?**
Yes, it can name the tools to use instead. Meridian's `lookup_project_status` description ends this way:

```text
This tool does not return permit or invoicing information.
Use get_permit_status or get_billing_summary for those.
```

**Will careful wording separate tools that nearly duplicate each other?**
It can't help much there. Overlapping tools should become one tool with a parameter, such as `fields`, that says what to return. Tools that do different jobs remain separate.

**How do I know the rewrite is an improvement?**
Measure it with an eval, which is a fixed set of test questions with known right answers that you run against Claude and score. To test tool selection, label every question with the right tool calls. Run the identical questions once with the old tools and once with the new ones, and compare the two scores.